**Email: links for the Claude Haiku 4.5 briefing**

Hi Priya,

You asked for background before Thursday's review of our writing-feedback tool, which calls Claude Haiku 4.5 on the Claude API. Your four questions, in order:

*How was the model tested for safety?* Read the system card, at https://www.anthropic.com/claude-haiku-4-5-system-card. It is the document in which Anthropic sets out its safety evaluations of Claude Haiku 4.5 and its deployment decisions.

*What instructions does it have when you try it in the Claude app?* On claude.ai and in the Claude apps, Claude Haiku 4.5 runs with a system prompt, and the wording is public: https://platform.claude.com/docs/en/release-notes/system-prompts/overview#claude-haiku-4-5. Keep in mind that this text is published for those products specifically.

*Can we lower the bill?* There are two rates to look at. Sending work through the Batch API halves the price of both input and output on Claude Haiku 4.5, whose base rates are $1 and $5 per million tokens. With prompt caching, reading cached tokens costs $0.10 per million on this model. Please don't reuse that cache number for other models in the slides, because cache read prices vary from one model to another. The complete list is at https://platform.claude.com/docs/en/about-claude/pricing.

*Why do our config files name the model in two ways?* One name is a pinned snapshot and the other is an alias that resolves to it. https://platform.claude.com/docs/en/about-claude/models/model-ids-and-versions explains how IDs, aliases and pinned snapshots work.

For the agenda, Haiku 4.5 is a legacy model, and Anthropic suggests considering Claude Haiku 5.5.

Tomás